**Choosing a helper for research that will have follow-ups**

Mei joined a team with a large unfamiliar codebase. Claude Code mapped the billing code for her using the built-in Explore agent, but when she asked Claude to have that same agent dig further, Claude had no way to reach it.

Explore is a subagent, an assistant that does a side task in its own context window. When a subagent completes, Claude receives its agent ID, the identifier that Claude can use to resume it. The built-in Explore and Plan agents are the exception: they can finish without giving Claude an ID to resume them with.

For work she expects to continue later, Mei should ask for the `general-purpose` subagent or a custom subagent:

```text
Use the general-purpose subagent to map the billing code
```

After it completes, she can ask Claude to resume it.